# What an append-only history does not protect

Keeping a Claude API conversation append-only satisfies the prefix check, the test that nothing before a replayed thinking block has changed. A perfectly unedited history can still lose reasoning in ways that have nothing to do with edits.

**The producing account lost its standing.** When a history holds a thinking block that another account produced, the API can leave it out if that account is no longer in good standing. Nothing fails: the model simply answers without that block's reasoning. Freezing prompts or tool definitions does not help, because the issue is where the block came from.

This rule applies to requests to:

- Claude Fable and Claude Mythos models
- Claude Opus 5, Claude Opus 5.5 and Claude Opus 5.6
- Claude Sonnet 5.5 and Claude Sonnet 5.6
- Claude Haiku 5.5

**A fallback went to an older model.** Thinking from Claude Fable 5.2 or Claude Mythos 5.2 is unreadable to every model released before them. If a turn falls back to Claude Opus 5.5, Claude Fable 5.1 or a refusal-fallback model, the blocks are dropped with reason `model_binding_mismatch`. Setting `prefix_mismatch_behavior` to `"error"` will not flag it, as the response is a 200 in both modes. Five models were seen dropping Claude Fable 5.2's blocks on the Claude API on 2026-11-25: Claude Fable 5.1, Opus 5.5, Sonnet 5.5, Haiku 5.5 and Opus 5.

After such a fallback, leave the dropped blocks in your `messages` array. They are omitted only from the older model's request, and the preserved-thinking beta header reports each one in `input_transformations`.